**How to reorder a Claude API prompt so that caching can lower time to first token**

Suppose a product-support bot on the Claude API puts the customer's name and today's date at the top of its prompt, above a long product manual. Prompt caching works on the prefix, the start of the prompt, so the changing details stand in front of the part worth reusing. These steps fix that.

1. **Sort the content.** Separate what is static (instructions, the manual) from what varies per request (name, date, question).
2. **Put static content first and variable content after it.** Once calls read the cache, they skip reprocessing the manual, and time to first token (TTFT, the delay before output begins) drops on each call that reads it.
3. **Run your eval.** Moving text around changes the prompt the model sees, so compare answer quality before and after on your evaluation set.
4. **Keep the rest of the request stable.** Switching the model, altering the tools, changing a request setting or editing anything already sent can restart the cache. Fix the configuration for the conversation, and let history grow only by appending.
5. **Confirm hits in the usage data.** Reading the code shows what you intended, and only the usage data shows whether cache reads happen. If reads later fall and you cannot see why, cache diagnostics show what changed.